**Manual context compaction in a Claude chat loop (Python)**

Manual context compaction keeps a user-driven Claude chat application without tools inside its context limits. The Claude Cookbook guide "Automatic context compaction" (November 24, 2025) lays it out for the Anthropic Python SDK in five steps. Count tokens after each response, compare the total with a threshold, and ask Claude for a summary once the threshold is passed. Then replace the whole message history with that summary, so the next user message builds on it rather than on the full transcript. For Opus 4.6, server-side compaction is the recommended route instead.